**The echoed `fallback` block**

`BetaFallbackBlockParam` is a `fallback` block from a prior response of the Claude beta Messages API, sent back in a later request. It marks the boundary between content produced before and after a fallback hop. The API accepts it in `messages[].content` and does not render it into the prompt. No validation compares it with the request's `fallbacks` chain or with the top-level `model`. The block should keep its original position when the assistant turn is returned.